**`.env.example` for Zoom Team Chat projects**

`.env.example` is a template that the Zoom plugin's team-chat environment setup guide says to create in the project root. It sorts the variables into three groups: app credentials required for both the Team Chat API and the Chatbot API, chatbot credentials required for the Chatbot API only, and server configuration.

```bash
# Zoom App Credentials (Required for both APIs)
ZOOM_CLIENT_ID=
ZOOM_CLIENT_SECRET=
ZOOM_REDIRECT_URI=http://YOUR_DEV_HOST:4000/auth/callback

# Chatbot Credentials (Required for Chatbot API only)
ZOOM_BOT_JID=
ZOOM_VERIFICATION_TOKEN=
ZOOM_ACCOUNT_ID=

# Server Configuration
PORT=4000
```